**I'm new to this. Once my server gives the Electron app a Zoom Meeting SDK token, can I just keep that one and reuse it forever?**

No. The token is a Meeting SDK JWT (JSON Web Token), and the backend is meant to generate it as a short-lived credential, so it expires. The Meeting SDK Electron authentication pattern in the partner-built Zoom plugin, found in Anthropic's knowledge-work-plugins GitHub repository, lists this among its guardrails: "Refresh token on expiry windows." Plan for the app to get a fresh token on those expiry windows. Because JWT generation belongs to the backend in this pattern, and signing logic stays out of the Electron bundle, the replacement token comes from your server as well.